**Worked example: a first synchronous request to Claude in Python**

Suppose you want a short script that greets Claude and prints the answer, using the Anthropic Python SDK and its blocking client, `Anthropic`.

Start with the credential. The client looks in the `ANTHROPIC_API_KEY` environment variable unless told otherwise, so the script doesn't have to pass `api_key` at all. One convenient way to supply the variable is a `.env` file loaded with the python-dotenv package, which keeps the key from being stored in source control:

```bash
ANTHROPIC_API_KEY="my-anthropic-api-key"
```

With the variable present in the environment, the script is short:

```python
from anthropic import Anthropic

client = Anthropic()

message = client.messages.create(
    max_tokens=1024,
    messages=[{"role": "user", "content": "Hello, Claude"}],
    model="claude-opus-5-6",
)

for block in message.content:
    if block.type == "text":
        print(block.text)
```

The call passes three arguments: `max_tokens`, the `messages` list holding one user turn, and the `model`, here `claude-opus-5-6`. The reply's `content` holds content blocks, each carrying a `type`. The loop checks for `"text"` and prints the `text` attribute of the blocks that match.

One condition can add a step. When the key is a personal or service account key whose scope is the organization, the request should also identify a workspace. Put the workspace ID in the request header named `anthropic-workspace-id`.